**Q: What counts as "needs attention" when month-end-prep closes a Zoho Books ledger?**

The count of uncategorised transactions, meaning bank-feed lines the owner has not yet coded. In Anthropic's Small Business plugin, the month-end-prep skill has Claude call `list_bank_accounts` with `filter_by=Status.Active`. That returns every bank and cash account with `current_balance`, `bank_balance` and `uncategorized_transactions`, and the last of these is the signal. Step 2 of the close reports it broken down by account, in this form:

```
Uncategorised bank transactions:   9 across 2 accounts (Operating 7, Savings 2)
```

The same count is carried into the "Needs attention" row of the Step 6 summary block.